**Removing sensitive text from agent memory history**

A secret or piece of PII that lands in a Claude Managed Agents memory store (beta) also appears in the store's history, because every change to a memory produces an immutable version. Removing such material, or honoring a user's deletion request, calls for erasing the text of an old version without losing the facts about who acted and at what time. The operation that clears a historical version's content while keeping that audit information is redact.